**Q: We're building a little chatbot over our database, and every so often the generated SQL just blows up when we run it. Is there a pattern for having Claude fix its own queries?**

Yes. The Claude Cookbook's Text to SQL guide (Python, September 23, 2024) calls it query self-improvement. It is a loop: the SQL that Claude generates is executed, and if execution fails, Claude is given the error, analyzes it and rewrites the query.

The guide names three benefits. Error handling catches and responds to SQL syntax errors and other execution issues. Iterative refinement lets the model improve its output after a mistake. Performance improves in the sense that a valid, executable query becomes more likely. The example loop allows three attempts by default, and it retries only on execution errors, so a query that runs can still be wrong.